# Troubleshooting questions for Claude Security GitHub Action sign-in

These questions concern the Claude Security Plugin's GitHub Action when it uses workload identity federation or a cloud provider in place of a Claude API key.

**Which provider did the scan actually use?**
Search the run's log after the scan. The output is the one host that model requests can reach.

```bash
gh run view RUN_ID --log | grep -oE 'ALLOWED: [a-z0-9.-]+:[0-9]+'
```

**Why might sign-in fail after a repository is renamed or transferred?**
Either event can change the form of the repository's OIDC subject, and the wrong form fails the sign-in. Under GitHub's default subject template, which the plugin's CI guide assumes, the subject is `repo:<owner>@<owner-id>/<repo>@<repo-id>`. An older repository without immutable subject claims has `repo:<owner>/<repo>`.

**Why does the federation rule refuse pull requests?**
The rule's **Allowed events** field in the Claude Console defaults to **Only push**, which refuses them. It should be **Any event**, and **Branch / ref** should be empty.

**Can one federation rule cover several repositories?**
The CI guide calls for one rule for each repository, holding the owner, the owner's numeric ID and the repository name alone. The **Repository** field must never be blank, because a blank value matches every repository that the owner has.

**Is Claude Sonnet 5 still needed on a cloud provider if `default_sonnet_model` names a 5.5 model?**
Yes. Claude Sonnet 5 handles supporting steps and auto mode's classifier, which checks the commands that the scan runs. The classifier needs Sonnet 5 even when that input names a 5.5 model.